**The `instructions` parameter of server-side compaction**

`instructions` is the parameter of Claude API server-side compaction that accepts your own summarization prompt. On models with preserved thinking (those that check replayed `thinking` blocks against the conversation that produced them, such as Claude Fable 5.2 and Claude Haiku 5.5), the summarizer's input depends on the kind of compaction. Threshold compaction with custom `instructions` writes its summary without the earlier thinking. The summarizer of on-demand compaction, available under the beta `compact-2026-09-04` on certain models and platforms, always reads the earlier thinking.